**Inherited a service that sends Claude requests via Microsoft Foundry. Can I treat the analytics `/usage` totals as complete?**

Don't assume so. The documentation page for the Usage and Cost Analytics API does not list traffic from Microsoft Foundry, Amazon Bedrock or Vertex AI, so reports from `GET /v1/organizations/analytics/usage` and `GET /v1/organizations/analytics/cost` may leave those requests out.

First find out whether that traffic appears in an organization whose usage reports you have a credential for. If it doesn't, build the profile from one of two other places: the `usage` objects your application has logged, or the billing view of the cloud platform itself.